A developer for a choir's rehearsal tool wants her Zoom App's in-meeting panel to ask for the song list, but only once the other half of the app, running in the main Zoom client, is there to answer. She needs a signal that it has arrived.

The Zoom Apps SDK provides that signal as the `onConnect` event. As described in the Zoom plugin's zoom-apps-sdk skill in Anthropic's knowledge-work-plugins repository, `onConnect` fires when the other instance of the Zoom App connects. An instance listens for it with `zoomSdk.addEventListener('onConnect', handler)`:

```javascript
zoomSdk.addEventListener('onConnect', (event) => {
  console.log('Other instance connected');
});
```

The plugin's example lists `'onConnect'` among the capabilities passed to `zoomSdk.config()`, and both instances must call `zoomSdk.connect()`. The listener is a useful place for her first request, because messages are lost if the other instance isn't running.